**Decision guide: what stays in `SKILL.md` and what moves out**

An Agent Skill's `SKILL.md` has YAML frontmatter and a body of instructions. Claude loads supporting files only when a task needs them, an approach called progressive disclosure. These questions help place each piece of content.

**Is it the Skill's identity or trigger?** Put it in the frontmatter, where `name` and `description` are both mandatory. Guidance on when to use the Skill goes in `description`, which holds up to 1,024 characters, must have content, and accepts no XML tags.

**Would the body reach 500 lines?** For optimal performance the body should remain under 500 lines. Once content outgrows that budget, split it into separate files using progressive disclosure. A data Skill could keep an overview in `SKILL.md` and move domain detail to `reference/finance.md` and `reference/sales.md`.

**How should moved files be referenced?** Keep references one level deep, and write each path with forward slashes, never backslashes.

**Will the statement go out of date?** Time-sensitive information should be left out. If it must be kept, confine it to an "old patterns" section.

**Is it a procedure?** Lay it out as a workflow with clear steps.

**Is it an example?** Make it concrete. An actual command such as `python scripts/pdf_to_images.py form.pdf` qualifies; an abstract remark about converting files does not.

**Does the same idea appear in several files?** Use one term for it everywhere. Splitting a Skill does not relax the need for consistent terminology, so a "field" in the body should still be a "field" in the reference files.